# Workspace membership removal in the Claude API

A Workspace Member is a user who belongs to a particular workspace in an organization. The Claude API operation that ends such a membership is called Delete Workspace Member. The Claude API reference files it among the beta organization endpoints, grouped under workspaces and then members, and its URL follows the same nesting:

```
DELETE /v1/organizations/workspaces/{workspace_id}/members/{user_id}
```

Read from left to right, the path moves from organizations to one workspace, then to that workspace's members, and finally to a single user.

When the removal succeeds, the endpoint answers with a small confirmation object made of three fields. Two of them, `user_id` and `workspace_id`, are strings. The third, `type`, reports the deleted object type. Its value is constant for Workspace Members: `"workspace_member_deleted"`. A sample response with HTTP status 200 looks like this:

```json
{
  "type": "workspace_member_deleted",
  "user_id": "user_01WxYzAbCdEfGhJkMnPqRsTu",
  "workspace_id": "wrkspc_01AbCdEfGhJkLmNpQrStUvWx"
}
```

In this sample the user's ID begins with `user_` and the workspace's ID begins with `wrkspc_`, which makes the two values easy to tell apart by eye. Because `type` is fixed, it says only what kind of deletion took place. The two ID fields are the part of the response that says which user and which workspace were involved.